**unzip, unrar, 7zip, rg, fd, bc and sqlite in code execution**

These seven programs are among the command-line tools included in the container of the Claude API code execution tool; `rg` is ripgrep. They come in addition to the pre-installed Python libraries, and the list gives examples without being exhaustive. Claude runs shell commands through the `bash_code_execution` sub-tool, which it gains automatically once the request provides the code execution tool.